`environment_variable` is a vault credential type in Claude Managed Agents for secrets that a third-party API or CLI needs. Inside the agent's shell, the variable holds an opaque placeholder; the real secret is substituted at egress, when the request leaves the environment. For cloud environments this is the first-class option and the one to check before building anything else. Self-hosted sandboxes do not yet support these env-var credentials.